A real-estate platform generates long neighborhood reports and lets the Python SDK continue them after cutoffs. The developer assumes that one call in her code means one billed request and a finished report. Then a report gets published with its last section missing.

Both assumptions need correcting for Resumable Messages, the Claude API beta that spreads one turn over several requests. Her client is set up this way:

```python
from anthropic import Anthropic, BetaAutoResumeMiddleware

client = Anthropic(middleware=[BetaAutoResumeMiddleware(max_resumes=3)])
```

The SDK returns one combined response, but the API bills each request behind it. That response can also be unfinished in two cases: the turn reaches the limit on resuming requests, three in this setup, or it gets no resumption token. Before publishing, her code should check the last response. A `stop_reason` of `end_turn` means the turn is finished, and `stop_details` is where resumption information appears.